Lovable, a platform that builds software from plain-language descriptions, was used by a non-technical founder named Alan who set out to fix healthcare staffing. According to Anthropic's case study on Lovable, Alan built an AI-powered staffing platform on it in five months, and that platform was generating a million dollars in revenue. Anthropic offers him as an example of people close to a problem creating the software to solve it.